**What does using our own bucket for Enterprise Frontier Safeguards commit my team to, day to day?**

Mainly to review work. Customer-owned storage in Enterprise Frontier Safeguards (EFS), in beta on Claude Platform, needs Anthropic Human Review to be off. With it off, people at your organization must review Safety Cases, so line up those reviewers before you connect the bucket.

There's a planning constraint on the bucket itself too: plan to use it with one Anthropic organization only, rather than sharing it among several.

Two related effects are worth knowing. Using your own storage can permanently turn on Access Transparency, and although you can later change the bucket or stop using it, stopping takes the workspace off EFS.